Anyone tracing how Working Groups and Interest Groups were formalized in Model Context Protocol (MCP) governance will arrive at a Standards Track proposal that tadasant created on 2025-08-05 without a sponsor: SEP-1302, "Formalize Working Groups and Interest Groups in MCP Governance". Because it reached Final status, the text shows the design as it was accepted and leaves out whatever changed later. For authoritative requirements, a reader goes to the current specification and its changelog rather than to this historical record.